**New to this. Can someone give me a curl command for reading a workspace straight from api.anthropic.com, and show me where my API key goes?**

Call the Get Workspace endpoint, which sits in the Claude API's beta organization workspaces group. Set `WORKSPACE_ID` to the ID of the Workspace and `ANTHROPIC_API_KEY` to your key, then run:

```bash
curl https://api.anthropic.com/v1/organizations/workspaces/$WORKSPACE_ID \
    -H 'anthropic-version: 2026-10-21' \
    -H "Authorization: Bearer $ANTHROPIC_API_KEY"
```

Your key travels in the `Authorization` header as a Bearer token, meaning the word `Bearer`, a space, and then the key. The other header sets `anthropic-version` to `2026-10-21`. This form is for calling the Claude API directly; Claude Platform on AWS and Google Cloud (Anthropic managed) use different hosts and credentials.